**Triggering the Claude CLI binary download on older versions**

Sending any message in a new conversation or task makes Claude Desktop on third-party (3P) download the current Claude CLI binary, the helper program behind conversations and claude.ai imports, so Claude's answer may take a while. Do this with the import wizard closed, and reopen the wizard once the reply arrives. No app update or reinstall is required. These steps address a message exclusive to versions before 4.23118.0: "Importing a claude.ai export needs a newer version of this app".